Before writing a full connector for a restaurant chain's menu-planning tool, a developer wants to fetch one spreadsheet that Claude created in a claude.ai chat, straight from the terminal. The Claude Compliance API, for Claude Enterprise organizations, serves it with a GET request and a Compliance Access Key holding `read:compliance_user_data`.

An ID from a message's `files` array goes to `https://api.anthropic.com/v1/compliance/apps/chats/files/{file_id}/content`. This ID came from `generated_files`, so `generated-files` replaces `files` in the path:

```bash
curl --fail-with-body -sS \
  "https://api.anthropic.com/v1/compliance/apps/chats/generated-files/claude_gen_file_01TbR8wAcCeFhJkLnPqStUvX/content" \
  -H "x-api-key: $ANTHROPIC_COMPLIANCE_ACCESS_KEY" \
  -H "anthropic-version: 2026-10-21" \
  --output "requirements_summary.csv"
```

Both headers are the same for either path, and `--output` names the saved file. An Admin API key (`sk-ant-admin01-...`) gets 403 Forbidden here.